**Q: Can I take a back-pay figure from the claude-for-legal wage-hour-qa skill and just cut the check?**

The skill is not built for that. In Anthropic's employment-legal plugin, wage-hour-qa requires any back-pay amount it produces to carry this tag on the same line where the number appears:

```
[verify — consult wage-and-hour counsel before asserting or paying]
```

The tag covers both asserting the amount and paying it. The skill explains the requirement this way: "The computation is specialist work; the skill is scaffolding, not opinion." The plugin's README takes the same position for every output, describing each as a draft for attorney review and not a legal conclusion.